**Proving that middleware leaves past turns alone**

*There's a logging-and-cleanup layer between our app and the Claude API. How can I verify it isn't modifying earlier Claude Fable 5.1 turns?*

Two checks will show it. The first uses the API: run a session with `thinking.block_binding.prefix_mismatch_behavior` set to `"drop_block"` and log `input_transformations`. That setting drops thinking blocks that fail the prefix check (the test that everything ahead of a block is unchanged), and it requires the beta header `thinking-binding-controls-2026-08-01`. The second is a direct comparison: capture the exact requests your layer sends over a few normal turns, then diff consecutive ones. Each request should match the one before it up to the newly appended turns.